Writing prompts that are clear and direct, making them specific, organizing them with XML tags, and supplying examples are four skills taught in sequence to learners using Claude on Google Cloud's Vertex AI. Claude Academy groups them in its course "Claude on Google Cloud", right after the material on evaluating prompts, under the module heading "Prompt engineering techniques".